**Experienced with sessions, new to scheduling. Is CreateDeployment in Claude Managed Agents a stripped-down request, or does it take the optional session settings too?**

It takes them. Optional session configuration such as `resources`, `vault_ids` and `budget` works on CreateDeployment (Managed Agents beta) the same way as on CreateSession. A deployment is the resource that fires sessions on a schedule.

```json
{
  "agent": "agent_abc123",
  "environment_id": "env_abc123",
  "vault_ids": ["vlt_abc123"],
  "budget": {
    "type": "limit",
    "max_list_cost": { "amount": "500", "currency": "USD" }
  },
  "schedule": { "type": "cron", "expression": "0 20 * * 5", "timezone": "America/New_York" }
}
```

The `budget` is copied onto every session that the deployment fires, so here each fired session gets its own $5 cap. The amount is an integer string in cents, which makes `"500"` five dollars.